# Support reply: a computer use agent on Google Cloud

**Question.** Our agent runs on Claude Fable 5.1 through Claude Models on Google Cloud (Google managed) and uses the `computer_20251124` tool. Can we change the model ID to `claude-fable-5-2` and leave everything else alone?

**Reply.** The platform is fine. When Claude Fable 5.2 launched on November 9, 2026, both Google Cloud offerings (Anthropic managed and Google managed) were among its six platforms. The other four were the Claude API, Amazon Bedrock (`bedrock-runtime`), Claude Platform on AWS, and Claude in Microsoft Foundry.

Changing only the ID is not enough. The launch notes gave two steps for anyone moving from Claude Fable 5.1 to Claude Fable 5.2 or Claude Mythos 5.2:

1. Replace `computer_20251124` with the computer use toolset. On the new models, the earlier tool returned a 400 error everywhere except Amazon Bedrock, and Google Cloud is outside that exception.
2. Before switching, find out whether your code changes `system`, `tools`, or earlier messages. This matters because of the prefix check: with `prefix_mismatch_behavior` unset, a request that failed it got a 400 error on every account.

A third new source of 400 errors applies if your agent uses the advisor tool. With either new model as the executor, only Claude Fable 5.2 or Claude Mythos 5.2 was accepted as the advisor.

You also mentioned wanting smaller requests. Message threads, the Messages API beta from November 2, 2026 that kept conversations on the server, listed the Anthropic managed Google Cloud offering, the Claude API, Claude Platform on AWS, and Claude in Microsoft Foundry. Your Google managed offering was not among those four.